Priya runs a support bot over her company's help articles and has been checking its answers by skimming a few each morning. She wants a repeatable score. The Claude Cookbook guide "Retrieval augmented generation" (published July 2, 2024) shows a pattern that fits. Retrieval augmented generation (RAG) means fetching relevant documents and giving them to Claude before it answers. The guide's end-to-end evaluation runs 100 questions, each paired with a reference Correct Answer. A second model acts as judge and compares that reference with the pipeline's Generated Answer. In the recorded run, Claude 3.5 Sonnet judged and Claude 3 Haiku generated. Each verdict has this shape:

```
<content>
<explanation>The Generated Answer is correct...</explanation>
<is_correct>true</is_correct>
</content>
```

The `<is_correct>` value is true or false, and the `<explanation>` tells Priya why an answer passed or failed.